**The Development Partner Program: what it is and why it exists**

Anthropic's default position is that it does not train its models on data that customers generate through its commercial products, such as Claude for Work and the Claude API. The Development Partner Program is an optional arrangement on top of that default. An eligible organization can choose to share its Claude Code sessions with Anthropic, and Anthropic may then use those sessions to improve its services, including by training models. Participation is voluntary, and it is meant to be a transparent way for an organization to help shape Claude while keeping control over its data.

Anthropic names three purposes for the shared sessions. They help it strengthen Claude's coding capabilities for all users. They let it improve its models on the basis of how developers really work. They also help advance AI-assisted coding as a field.

The scope of sharing is narrow. Anthropic receives only the input and output tokens of Claude Code, meaning what is sent to the model and what the model returns, and only from the first-party Claude API. When an organization uses commercial products, two kinds of activity stay outside the program:

- use of the Claude apps
- API calls that are unrelated to Claude Code

Consider an enrolled company whose engineers run Claude Code on the first-party Claude API, and which also operates a customer support bot that calls the Claude API. The engineers' Claude Code tokens are shared under the program. The support bot's calls have nothing to do with Claude Code, so data sharing does not apply to them.